**Q: I'm new to brand writing and keep seeing "tone" used as if it were separate from "voice". What does tone mean in Tribe AI's Brand Voice plugin?**

Tone, in the enforcement model of the Brand Voice plugin for Claude Cowork, is HOW the brand speaks in a given moment. It covers three things: formality, energy and technical depth. Tone adapts to context, and the plugin compares this to the way a person adjusts their tone when speaking to a friend, to a CEO or to a large audience. Voice is the other half of the model. It describes who the brand is (personality, values, identity) and stays the same while tone moves.